**My server declares `io.modelcontextprotocol/events` right in its `initialize` response. Declaring it should be enough for the MCP Inspector to show an Events tab, shouldn't it?**

It isn't enough on a legacy connection. The Events extension exists only on the modern protocol era (MCP revision 2026-07-28), so on a legacy connection the Inspector sends no `events/*` request and shows no Events tab, even when the server declares the extension in `initialize`. A legacy server that advertises Events is non-conformant.

The tab appears on a modern connection to a server that advertises the extension. In the web client, Protocol Era is under **Server Settings** and defaults to `legacy`. Choosing `modern` pins `2026-07-28` with no fallback, so a non-modern server fails loudly.